Viewing, creating and editing files were all possible from the first day of Claude's text editor tool. On October 22, 2024, the initial release supplied those capabilities through `view`, `create`, `str_replace`, `insert` and `undo_edit`, five commands in total. It shipped with Claude Sonnet 3.5, which has since been retired. That five-command version was identified as `text_editor_20241022`.